# Worked Example: Two Client Matters in the Privacy Legal Plugin

This example follows a practitioner with two clients through three components of Privacy Legal, a plugin on the Claude marketplace. Each component behaves as the plugin's listing describes.

**Opening a workspace.** The practitioner uses matter-workspace to create a matter workspace for the first client. The component exists for multi-client practitioners, and it keeps the context of each client or engagement separate from all the others.

**Reviewing an agreement.** In that workspace, the practitioner types "review this DPA", where DPA means Data Processing Agreement. That phrase is one of the triggers for dpa-review, which checks the agreement against the practitioner's DPA playbook. The component auto-detects whether the user is processor or controller and then applies the half of the playbook that fits that role.

**Changing clients.** The practitioner creates a workspace for the second client and switches to it. Listing the workspaces is another available operation.

**Drafting an assessment.** Next comes the request "write a PIA", meaning a Privacy Impact Assessment. It triggers pia-generation, which writes assessments for a new feature, product or processing activity. The result is in house format, built on the structure learned from the practitioner's seed PIA.

**Finishing.** Two matter-workspace operations remain. The practitioner can close a workspace, or detach and work at practice level.